**Learning the house style without the old memos**

A newly hired lawyer could skip reading old memos and still work in the house style, in one picture of the future reported by Anthropic on December 8, 2025. In that picture the newcomer invokes a skill, a reusable instruction file for Claude, that teaches Claude the corporate group's preferred format for board minutes or the writing style of the team's product lawyer. Prompt libraries and skills would together pass the team's accumulated knowledge to each new arrival. This was something envisioned rather than a practice in place, and the person envisioning it was Anthropic product lawyer Mark Pike.